In June 2026, a freelance architect talked through a tricky renovation budget aloud with Claude and felt that the replies came fast but stayed near the surface. He asked a colleague why. The explanation lies in the model behind voice mode, the spoken-conversation feature of the Claude apps. Until the update of July 23, 2026, voice mode ran only on Claude Haiku. Anthropic said it had chosen Claude Haiku for speed, and acknowledged the trade-off: "It kept conversations quick, but not always deep." The July 23 update made Claude Opus and Claude Sonnet, which Anthropic describes as models designed for hard problem-solving, available in voice mode. On a paid plan, the architect can now pick one of them from the model picker.